`allowManagedModsOnly` and `allowManagedHooksOnly` both restrict Claude Code mods, the plugins that run code inside Claude Code, but to different extents. `allowManagedModsOnly` is an option on the built-in guard, a policy mod loaded ahead of every mod a user installs. It makes Claude Code refuse users' own mods so that none of their hooks run, while users' settings hooks, status lines, and `/goal` keep working. `allowManagedHooksOnly` is wider: only the organization's mods and the mods built into Claude Code load, and hooks in users' own settings files are blocked too.